**Q: Out of curiosity, before Claude gets involved at all, how good are the results in that Cookbook Pinecone demo when you just search with the question as typed?**

They are on topic. The Claude Cookbook recipe "Retrieval-augmented generation using Pinecone" (February 18, 2024) embedded "I want to get my daughter more interested in science. What kind of gifts should I get her?" with Voyage AI's voyage-2 model and asked its Amazon products index for five matches. They came back in descending score order, from about 0.773 down to 0.765. Most were science kits: the Scientific Explorer My First Science kit ranked first and the Super Science Magnet Kit second, followed by the BRIGHT Atom Model, the Thames & Kosmos Biology Genetics and DNA set, and Nancy B's Science Club binoculars with a wildlife journal.